A publishing house's IT lead worries that a file Claude Desktop on 3P (third-party) downloads from Anthropic could add or remove models for editors overnight. She considers blocking the download to freeze the choices.

Blocking it would not control access. The file is Anthropic's model catalog, which supplies picker names, descriptions and effort options, and it never changes which models people can use. It has one further role: on the Claude API (also on AWS or Google Cloud), when `inferenceModels` is not set, the catalog names the default model. When `modelCatalogEnabled` (since version 2.110.0, not available in the Admin Console) is off, the app's bundled copy names it instead.

To choose the picker's models and the default herself, she sets `inferenceModels`, whose entries replace any discovered models and whose first entry is the default:

```json
{"inferenceModels": ["claude-sonnet-5", "claude-opus-4-8"]}
```